**How range-rollup mode aggregates values**

Range-rollup mode on `GET /v1/organizations/analytics/plugins` (Claude API, beta), enabled with `starting_date`, adds up addable counters across the days in the range. Distinct counts get different treatment: they are never summed where summing could double-count. Depending on the field, the range value is recomputed exactly over the window, approximate with typical error under 2%, or null. Creation-event counts are a per-day sum that is itself exact, because their daily values cannot overlap. Each field's own description says which case applies.